**Leaving the caller's request untouched in the C# SDK**

A request that a caller builds with the Anthropic SDK for C# is not supposed to be validated, reordered, filled with defaults or trimmed by SDK code, and a change that does any of those four things to part of it is flagged as Important in review. Repeating on the client a validation that the API already performs earns that label too. Both rules are written in the `REVIEW.md` file of the GitHub repository anthropics/anthropic-sdk-csharp.